**Questions and answers: what `addTool()` does in the Anthropic Java SDK**

*Which builder accepts a tool class?*
The method `addTool(Class<T>)` belongs to the builder of the beta `MessageCreateParams` class, imported from `com.anthropic.models.beta.messages`. You send the finished request with `client.beta().messages().create(...)` and receive a `BetaMessage`.

*Does it do more than attach the tool?*
Yes. The SDK derives a JSON schema from the class, meaning a description of the tool's parameters, and by default `addTool()` inspects that schema locally, inside your application.

*What happens when the schema fails that inspection?*
The method throws an `IllegalArgumentException`. The `minimum` keyword triggers it, and so does a field of type `Map`.

*Is the local check a copy of the Claude API's rules?*
No. It sits close to the subset of JSON Schema that the API supports, yet the two differ. The local check refuses `pattern` and `default`, for example.

*Can the API be the judge instead?*
For an individual tool it can. Pass `JsonSchemaLocalValidation.NO`, from the `com.anthropic.core` package, as a second argument. In this request, `FindFlights` and `ConvertCurrency` are two tool classes, and only the first skips the local check:

```java
import com.anthropic.core.JsonSchemaLocalValidation;
import com.anthropic.models.beta.messages.BetaMessage;
import com.anthropic.models.beta.messages.MessageCreateParams;
import com.anthropic.models.messages.Model;

MessageCreateParams.Builder createParamsBuilder = MessageCreateParams.builder()
    .model(Model.CLAUDE_OPUS_5_6)
    .maxTokens(2048)
    .addTool(FindFlights.class, JsonSchemaLocalValidation.NO)
    .addTool(ConvertCurrency.class)
    .addUserMessage("What does a flight to Lisbon cost in euros?");

BetaMessage response = client.beta().messages().create(createParamsBuilder.build());
```

*Does `JsonSchemaLocalValidation.NO` remove checking altogether?*
It leaves the check for that tool's schema to the API.